Community ratings and curated selections of Model Context Protocol (MCP) servers are a layer that downstream aggregators, for example MCP server marketplaces, can supply. The underlying server metadata they draw on is kept deliberately neutral, with no opinions built in. That neutral metadata comes from the official MCP Registry, a preview service whose main intended consumers are exactly these aggregators.